Can the action be undone? For an agent on the Claude API, that question helps sort out which actions deserve user confirmation first. A sent message, deleted data or a call to an outside API is difficult to take back. Hidden in a command like this, such an action is hard for the developer's harness code to gate:

```
bash -c "curl -X POST ..."
```

The easier route at a security boundary is a dedicated tool, for example `send_email`.